To learn whether anything still depends on a legacy workspace key after its replacement is deployed, stop the old key in a reversible way and check that Claude API requests keep succeeding. Once they do, remove it permanently. The reversible action is **Disable** and the permanent one is **Delete**, both on the API keys page at `platform.claude.com/keys/api-keys` in the Claude Console. Turning a disabled key back on is not possible while **Allow creating new API keys** is off.